`getMediaStream()` is the Zoom Video SDK client method that returns the media stream, and the Zoom plugin's framework-integrations guide says to call it only after `join()`. It is the last of four setup steps that web apps in any framework should always perform in the same order: create the client, initialize it, join, then get the stream.

```typescript
// Always follow this order:
const client = ZoomVideo.createClient();
await client.init(...);
await client.join(...);
const stream = client.getMediaStream(); // ONLY after join()
```